# Code review: a setup script for Cowork on Linux workstations

A teammate submitted this script to prepare machines for Cowork, the part of the Claude desktop app (beta on Linux) that runs longer agentic work in a virtual machine hosted with QEMU and KVM.

```bash
# Prepare any team Linux machine for Cowork
sudo apt install qemu-system-x86 ovmf virtiofsd
sudo usermod -aG kvm $USER
sudo modprobe vhost_vsock
```

**Comment on line 1.** "Any" is too broad. The Linux beta of the desktop app supports only Debian-based distributions, so the team's Fedora and RHEL machines are out of scope for now. State that in the comment.

**Comment on line 2.** These are the QEMU and UEFI firmware packages that resolve "Cowork requires QEMU", but only on x86_64. An arm64 machine needs a different list:

```bash
sudo apt install qemu-system-arm qemu-efi-aarch64 virtiofsd
```

Ubuntu 22.04 needs its own branch too. That release has no `virtiofsd` package, and the app falls back to a bundled copy, so drop the name there. The app must be restarted after the packages are installed.

**Comment on line 3.** The command is the right fix for "Claude doesn't have permission to use virtualization (/dev/kvm)", since it adds the user to the `kvm` group. The script should also tell the user to log out and back in, which is part of the fix.

**Comment on line 4.** This won't survive a reboot. Add the line that loads the `vhost_vsock` kernel module on every boot:

```bash
echo vhost_vsock | sudo tee /etc/modules-load.d/vhost_vsock.conf
```

**Verdict:** changes requested.